Timing decides whether a departing customer's reply to Anthropic is likely to be read. When a platform on Claude Platform deletes an Enterprise Frontier Safeguards (EFS) customer's user profile, archiving the linked workspace detaches the bucket, and a response sent after that point might go unread. The platform avoids this by acting before it archives: it ends all requests carrying the user profile ID, has the customer answer, and waits for closure of the open Safety Cases.